# How to return a Claude Desktop fleet from the Enterprise Admin Console to MDM

Devices leave the Enterprise Admin Console when you deploy a managed profile to them (a macOS configuration profile, a Windows registry policy, or `/etc/claude-desktop/managed-settings.json` on Linux). Two kinds of profile do this: your earlier profile for MDM or bootstrap delivery, or a profile of standard Claude Desktop keys. These steps cover the first kind.

1. **Start from the earlier profile.** Use the one that configured the fleet through MDM or a bootstrap server before the move to the console.
2. **Set the two deployment keys.** Set `deploymentMode` to `3p` and `disableDeploymentModeChooser` to `true`.
3. **Decide about conversation history.** Conversations that users created under the console's configuration remain on the device, but the app's history doesn't show them under the profile. If users should be able to import them, set `claudeAiImport` in the profile with `enabled` set to `true`.
4. **Deploy the profile.** Each device switches to the profile's configuration the next time the app launches.
5. **Leave the restriction in place.** The profile must keep a key that restricts the deployment mode after the return is finished.

Step 5 is easy to undo by accident during a later cleanup. On Claude Desktop 2.37337.0 or later, a device whose profile has no such key goes back to the admin console's configuration at its next launch, and the app doesn't ask the user first. For a fleet that moved to standard Claude Desktop instead, the key to keep is `forceLoginOrgUUID`.